**Q: Does Anthropic keep a record anywhere of why it turned down a federated login? We use Okta.**

Yes, in the Claude Console. When a Workload Identity Federation (WIF) exchange, the step that swaps your Okta JWT for an Anthropic access token, fails with HTTP `401`, error type `authentication_error` and the message `Authentication failed`, the response is opaque and names no cause. Open the authentication history page to read the deny reason:

`https://platform.claude.com/keys/workload-identity?tab=history`

Since your provider is Okta, inspect the `issuer_url` of your Anthropic federation issuer before anything else. A mismatch there is the most common Okta-side cause. The value has to include the `/oauth2/<auth-server-id>` path of a custom authorization server, and the Okta org authorization server is not usable.